A solo practitioner already has a form letter and a spreadsheet of client registrations, and she does not want to retype their contents into a chat window. The ip-legal plugin in the anthropics/claude-for-legal repository anticipates this in Part 3 of its cold-start interview, "Practice documents," which takes 1-2 minutes and comes before any enforcement or approval questions.

Claude asks her to paste contents, share file paths or point to Drive links for whichever of six documents she has: a portfolio list, brand guidelines, a cease-and-desist template, an enforcement playbook, an OSS (open source) policy, and the IP clauses of a standard agreement, meaning an in-licensing, out-licensing or assignment template. None is mandatory. The script says, "Share whatever you have. Skip what you don't." She can hand over her letter and spreadsheet and leave the other four aside.